**Q: Probably a beginner mistake, but I wanted to write `Messages: "Hello Claude"` in my Go request. Can't I just give it a string?**

Not in that field. In the Anthropic SDK for Go, `Messages` on the request struct `anthropic.MessageNewParams` is a slice of `anthropic.MessageParam` values, written `[]anthropic.MessageParam`. Building a user's text message takes two nested helpers: `anthropic.NewTextBlock("...")` turns your string into a text block, and `anthropic.NewUserMessage(...)` wraps that block into a message from the user. Your greeting becomes:

```go
Messages: []anthropic.MessageParam{
	anthropic.NewUserMessage(anthropic.NewTextBlock("Hello Claude")),
},
```

Place that inside the `anthropic.MessageNewParams` struct that you pass to `client.Messages.New`, alongside `MaxTokens` and `Model`.